Two values of `stop_reason` steer a tool loop on the Claude Messages API, meaning the exchange in which Claude calls a tool and your code returns the result. `tool_use` calls for one more request, which carries the tool's result. `end_turn` brings the loop to an end. These two are not the complete list, because the API has other stop reasons as well.

```json
"stop_reason": "tool_use"
```

```json
"stop_reason": "end_turn"
```